Report depth is an optional setting in the Claude for Manufacturing `onboarding` skill, captured in Step 5 with one question: "Do you want reports summary-first with the detail behind it, or full detail?" The answer is stored in the plant's profile, where the `ncr-writeup` and `root-cause-capa` skills read it. If the user defers the question, Claude does not ask it again, and the default of full detail applies.